Claude in Chrome offers three routes for feedback and problem reports. Thumbs up and thumbs down in the side panel rate Claude's individual responses. Suspected prompt injection should be reported if Claude behaves unexpectedly. Technical issues and account problems go to Support. Anthropic uses this feedback to improve Claude's browser capabilities and its safety measures.